**Unity Session Join Pattern (Zoom plugin)**

The Unity Session Join Pattern is an example in the video-sdk skill of the Zoom plugin, a Claude plugin for planning, building and debugging Zoom integrations. The plugin lives at `partner-built/zoom-plugin` in the anthropics/knowledge-work-plugins GitHub repository. The example consists of one C# method that joins a Zoom Video SDK session from Unity. It is asynchronous, returns a `Task`, and takes two strings, the session name and the user name:

```csharp
public async Task JoinVideoSession(string sessionName, string userName)
```

Two short notes about event handlers and scenes follow the method.